The manager of a security operations team has to report to her board how long incidents take to close. Her analysts lose whole afternoons to single cases, and she wants to know what improvement an AI-based platform has actually claimed.

Anthropic's case study of Artemis, a cybersecurity startup whose platform is built on Claude, gives a figure for mean time to resolution, the average time needed to resolve an incident. According to the case study, Artemis delivers a 96% reduction in that measure. The gain comes from eliminating multi-hour investigations. In their place, the platform produces structured attack reports that cite their evidence, together with response options, in under five minutes. The figure she can quote is therefore the case study's claim about Artemis: 96% lower, with reports in under five minutes.